**"Get user's voicemails" and "Get account voicemails" (Zoom Phone)**

"Get user's voicemails" is a Zoom Phone API endpoint that, according to the granular scopes reference in the partner-built Zoom plugin for Claude, accepts any of three granular OAuth scopes:

```
phone:read:list_voicemails
phone:read:list_voicemails:admin
phone:read:list_voicemails:master
```

Its counterpart "Get account voicemails" is listed with just the last two, the `:admin` and `:master` forms. The reference gives no unsuffixed scope for the account endpoint. The plugin is in Anthropic's knowledge-work-plugins GitHub repository.